Lucía builds a tool in which Claude asks small shop owners to choose a look for their brand. The choices appear as words such as "bold" or "classic", and the owners keep replying that they can't picture the difference.

The AskUserQuestion Previews demo in Anthropic's Claude Agent SDK demos repository addresses this problem. It is a branding assistant that renders the options of AskUserQuestion, through which Claude puts clarifying questions to the user, as visual HTML preview cards instead of plain text labels. The previews are opt-in, and the demo turns them on with this setting:

```
previewFormat: "html"
```

With that setting, each option includes a styled HTML mockup. Lucía can clone anthropics/claude-agent-sdk-demos and follow the README in the demo's directory to see the cards. The demo is intended for local development only, not for production or use at scale.